Privacy counsel at a software company is reviewing a vendor agreement and reaches language about passing user data to another company to train AI. Has a US regulator recently acted on that kind of sharing?

The Privacy Currency Watch file in the privacy-legal plugin of Anthropic's claude-for-legal repository, last verified on 2026-05-10, points to one case among its FTC enforcement trends. It reports that FTC v. Humor Rainbow/OkCupid (March 2026) treated undisclosed sharing of user data with a third party for AI training as a §5 violation. The file says to flag the case for any review of a DPA (data processing agreement) or privacy policy that involves AI training pathways. The clause in front of counsel is such a pathway, so the case belongs in her review notes.